**MCP request-response flow**

The request-response flow in the Model Context Protocol (MCP) describes the path of a query through an application that uses Claude. It begins with a user query. That query passes through an MCP client, the component that communicates with MCP servers and consumes what they expose, and onward to external services. The result then goes back to Claude.